Checking two hundred sources in parallel with Claude Managed Agents (beta) doesn't involve client code that opens a thread per source. Once the session's agent starts a dynamic workflow run, the server adds session threads whenever the workflow, which the agent wrote, calls for them. Who runs in those threads depends on one optional setting. Without any agents named there, the whole run consists of agents that the workflow defines for itself. That setting is the `workflows.predefined_agents` list.